**Budgeting for Claude Sonnet 5.5 with a Claude Opus 5.5 advisor. I penciled in one advisor call per coding task. Reasonable?**

Anthropic's measurement points much lower. With the advisor tool, the executor model (the one doing the work) can consult a second model. On September 24, 2026, Anthropic gave Claude Sonnet 5.5 a Claude Opus 5.5 advisor and ran one attempt on each of 20 SWE-bench Pro coding problems per configuration.

At `high`, its default effort, Claude Sonnet 5.5 consulted the advisor on none of the 20. At `xhigh`, it consulted on 3 problems without the suggested coding system prompt and on 4 with it. Each consult came on one of its attempts with the most turns. Twenty problems is a small check, so measure the consult rate on your own tasks before fixing a budget.